**Why would a cache read on Claude Fable 5.2 and one on Claude Opus 5.6 cost the same when their input prices are so different?**

Prompt cache reads are priced as a share of each model's base input price, and the share differs by model:

- 2.5%: Claude Fable 5.2, Mythos 5.2, Fable 5.1 and Mythos 5.1
- 5%: Claude Opus 5.6, Opus 5.5, Sonnet 5.6 and Sonnet 5.5
- 10%: the usual rate, which Claude Fable 5 follows

Fable 5.2 has $8 input, and 2.5% of that is $0.20 per million tokens. Opus 5.6 has $4 input, and 5% of that is also $0.20. Claude Fable 5, at 10% of $10, charges $1. Look up the percentage for each model, because no single cache read figure applies across the Claude lineup.